Before adding anything new to his team's Claude setup, Dev, a legal technology administrator, writes up a short inventory of what each addition brings with it. A case team has asked to search its Everlaw database from Claude, so he needs the exact names of the tools involved.

The Everlaw listing in the Claude marketplace gives them under the heading "Tools". There are three:

- `GetProjectSearchResult`
- `PostProjectSearch`
- `GetProjectBinders`

All three names include the word "Project"; two begin with "Get" and one with "Post". Dev can copy them into his inventory as written, alongside the listing's summary of the integration, "Search and explore your Everlaw database in Claude." The listing is on claude.com at https://claude.com/marketplace/plugins/everlaw.